An editor tidying a Zoom skill has mentioned several neighboring documents by wrapping their file names in code formatting. A teammate tells her those mentions won't register as connections between the pages, and she wants to know how to write them properly.

The markdown linking rules in the Zoom plugin's CONTRIBUTING.md (anthropics/knowledge-work-plugins) are marked as required. Local docs get real markdown links. Backticks should not be used for local doc references that are meant to be counted in relationship graphs. Paths must be repository-relative, and machine-local absolute paths such as `/home/your-user/...` must not be committed. The guide itself links this way:

```markdown
[skills/start/SKILL.md](skills/start/SKILL.md)
```

One more rule applies to new pages: every new `.md` file should be linked from at least one parent, index or `SKILL.md` file. She converts each backticked name into a link of this form.